**Q: I'm new to trial design. Who counts as a "vulnerable" participant in the NIH/FDA protocol template used by Anthropic's Clinical Trial Protocol skill, and what do I write if we enroll them?**

The template's list includes pregnant women, those who lack consent capacity (including the mentally ill), prisoners, cognitively impaired participants, children and employee volunteers. It says vulnerable participants are not limited to these groups. Where appropriate, Section 5.5, "Strategies for Recruitment and Retention," should justify including vulnerable participants and justify the strategy for recruiting them. It should also include safeguards for protecting vulnerable populations. When choosing the study population, the template directs you to refer to OHRP guidelines.